Joining a parent organization breaks older credentials without extending newer ones. On Claude Platform, requests to the beta Safety Cases API return 403 when the key predates the join, and the remedy is a freshly created key. The replacement is still confined to the Safety Cases of the organization it belongs to, even with a parent above it. Both behaviors concern the Console Admin API key, the credential for this API on Claude Platform.